Anselm leads a small reserving team and keeps a text file of review instructions that he pastes into Claude every three months, editing it slightly for each line of business. The versions have begun to drift apart.

Because a quarterly reserve review is the same loop every cycle, it suits a skill. Claude Academy's reserve review workflow, which starts in Claude Cowork, recommends getting the review working for one segment first, such as Personal Auto BI. Once it works there, Anselm asks Claude to save the review as a skill. Next quarter's review then follows the same steps across all of his lines. The division of responsibility in the workflow stays as it was: Claude validates formulas and flags anomalies, and a person signs off on the reserves.